**Recovering from `Autocompact is thrashing` in Claude Code**

The `Autocompact is thrashing` error appears when Claude Code's context refills to the limit repeatedly after automatic compaction. Several steps help you recover. Ask Claude to read the oversized file in smaller pieces, such as one function or a line range. Run `/compact` with a focus that leaves out the large output:

```
/compact keep only the plan and the diff
```

You can also hand the large-file work to a subagent, which runs in a separate context window. If you no longer need the earlier conversation, run `/clear`.